Setting up Vertex AI and making a request to Claude are taught together with the basics of API access. The same group of lessons goes on to multi-turn conversations, system prompts, temperature, response streaming, controlling model output and structured data. In Claude Academy's course "Claude with Google Cloud's Vertex AI", these subjects form the opening module, named "Accessing Claude with the API".